**Q: Turned on caching in our Claude API app. Timings look unchanged. Bug?**

Not necessarily, because caching isn't a guaranteed latency win. The reasoning behind it is sound: time to first token, the delay before a response starts, includes reading the part of the prompt that isn't cached. Even so, the gain in seconds can be too small to see, and time to first token also has a model-dependent floor.

To get a fair reading, time the cached and uncached versions within one run, on the same tasks and from the same client. Comparing with an earlier number is unreliable, since latency varies with traffic load and time of day. If the difference falls inside the noise, "can't tell" is a valid result.